Path A of the Common Room plugin's roi-attribution skill matches rep actions to accounts by domain and assigns each opportunity a label. "Sourced" means a successful sourced action on the domain happened before the opportunity was created and within the agreed lookback. "Influenced" means any action came before close. Everything else is not attributed. The labels are account-level: the opportunity is at a company the rep acted on, not necessarily from those contacts. If a contact the rep acted on (`recordId`) is on the opportunity, the match is upgraded to contact-level, the strongest evidence this path gives.